**Q: In the role permissions list I see both `connector_tool` and `connector_scope` resources. Do they use the same actions?**

No, each has its own vocabulary. In the Claude API's List RBAC Role Permissions response (`GET /v1/organizations/rbac_roles/{rbac_role_id}/permissions`), the `action` depends on the resource type.

A `connector_tool` grant applies to one tool of a connector, identified by `connector_id` and `tool_name`. It carries a tool-access action, which is either `use` or `always_allow`.

A `connector_scope` grant names an OAuth scope, identified by `connector_id` and `scope`. It carries the scope action `grant`, which means that the role may receive the named OAuth scope when tokens are minted for the connector.

These permissions come from the RBAC Roles API, which is available to Claude Enterprise organizations only.